A lab automation assistant runs for hours, with Claude starting instrument runs that send updates later. The history keeps growing, and the developer wants it shortened without giving up those background runs.

The runs are async tool calls in the Claude Messages API, and the fitting feature is compaction at a token threshold. It is a `context_management` edit, and it works with async tools. Compaction on demand, set through the `compaction` parameter, is rejected while `messages` contain a running result or a late result.

One condition decides the path. If `messages` already contain a `compaction` block that compaction on demand returned, the API rejects compaction at a token threshold on that request. To use the `compaction` parameter again in that case, the developer turns the async calls into ordinary calls: end each call, give it one final result in place of its first result, and remove its late results.